Summarizing old turns and introducing a new tool definition mid-conversation are two needs that can collide with preserved thinking, which checks that the conversation before a replayed thinking block is unchanged. Without beta support, a developer either measures and decides, or freezes and replays. With support, there is an append-only route for each: on-demand compaction under `compact-2026-09-04` for the summary, and a tool defined inside a message under `inline-tools-2026-09-15` for the new tool. Both are betas and are not offered everywhere.